For Claude's request to match a credential added through the Claude Tag API, it has to travel over HTTPS on port 443. The HTTP method makes no difference. Beyond that, the request must satisfy two lists on the credential at once: its host has to match `allowed_hosts`, and its path has to match `path_prefixes`. Matching just one of the two is not enough. These conditions hold for Bundle credentials in the beta API, which only Claude Enterprise organizations can use.